"Another organization's External Storage", as the only failed check when you save a workspace with an Enterprise Frontier Safeguards (beta) bucket on Amazon S3, has two fixes depending on where the Claude Console shows the error. Under **Safety Case and Transcript storage**, contact your Anthropic account team. Under **Sealed Safety Data storage**, use a new bucket name with a key and roles of its own, then start again with **Connect storage**.